During a quarterly permissions review, a developer at a museum audio-guide company finds an encryption key that the app no longer points to and prepares to revoke Anthropic's access to it. The key was replaced last week in the project's settings for Enterprise Frontier Safeguards (EFS), the beta feature on Google Cloud's Agent Platform that stores encrypted copies of covered Claude prompts and responses in the customer's buckets.

The access must stay. After an EFS key or bucket setting is replaced, removed or turned off, Anthropic still needs the old Cloud KMS key or Cloud Storage bucket for data that is already stored. It has to keep working in Google Cloud with the access originally granted. To learn how long, the developer retrieves the project's data controls, finds the key under `retired_keys` once it appears there, and keeps it until the listed `expires_at` time.